**I stored an OAuth login for an MCP server in a Claude Managed Agents vault. Can I read the access token back from the response and see when it runs out?**

You can see the expiry, when it is known, but you can't read the token. For a credential whose `auth.type` is `"mcp_oauth"`, the `auth` object returned by the beta endpoint `POST /v1/vaults/{vault_id}/credentials` holds these fields:

- `type`, set to `"mcp_oauth"`.
- `mcp_server_url`, the URL of the MCP server that the credential authenticates against.
- `expires_at`, optional, the time at which the access token expires, in RFC 3339. It is absent if the expiry isn't known.
- `refresh`, optional, the refresh token configuration for credentials that support token refresh.

The `access_token` from your request is a sensitive field and is left out. A missing `expires_at` means only that the expiry is unknown.